The remaining-install test for a Claude Enterprise MCP tunnel runs before the departing install is stopped. A member of your organization opens their connector settings in claude.ai, finds the connector, clicks **Connect** to sign in, and asks Claude to use one of its tools. Repeat this until the `mcp-proxy` log of an install that is staying shows `request completed` with status `200` or `202`. The only reason to skip it is that calls already fail on every install.